**Workspaces page: verifying an EFS bucket save**

The Workspaces page in the Claude Console shows whether saving a Google Cloud Storage bucket for Enterprise Frontier Safeguards (EFS, beta) worked. Open the workspace's side panel and look at **Case review by**, which should read **My organization**. Any other value means going back to that workspace on the Data retention page and clicking **Save** again, changes or not. When that click isn't possible, or the value still isn't **My organization**, contact your Anthropic account team before sending real traffic.